**Designing new test inputs for a rewrite or an uplift**

A same-stack uplift has no business rules or cases to draw on, so new test inputs are designed from `DELTA_CATALOG.md`; for a library, a single call with a single argument set is an input, and its result is saved per call or per site. A rewrite offers more material: `cases.json`, `BUSINESS_RULES.md` and the deviations the notes describe as deliberate. Hitting one of those deviations produces a difference that goes to a person for approval and is not treated as a defect. Claude follows these rules in the fresh-input check of the Code Modernization plugin's `modernize-verify` command.